**Can I feed a pipe or other raw `IO` straight into a Claude file upload in Ruby? Any catch?**

The Anthropic Ruby SDK accepts a raw `IO` descriptor for a file upload parameter such as `file:` in `anthropic.files.upload`. The catch is that retries are disabled. The library has no way to determine whether the descriptor is a file or a pipe, and a pipe cannot be rewound.

Normally the SDK retries certain errors, including connection errors and timeouts, up to two times. To avoid the raw-`IO` restriction, use another accepted form: file contents, a `StringIO`, or a `Pathname`.

```ruby
require "pathname"
anthropic = Anthropic::Client.new
file_metadata = anthropic.files.upload(file: Pathname("/path/to/file"))
```